Checking the browser, device, and network before a Zoom meeting or video session workflow launches is the purpose of "Probe SDK Preflight Readiness Gate". A Node.js backend that joins webhook handling with API orchestration through Rivet is described in "Rivet Event-Driven API Orchestrator". Tying Smart Embed events and Phone APIs to CRM workflows, with migration-safe data handling, is the aim of "Zoom Phone Smart Embed CRM Integration". These guides are listed by `zoom-general`, a skill of the Zoom plugin in the GitHub repository anthropics/knowledge-work-plugins.